**"How Anthropic runs large-scale code migrations with Claude Code"**

"How Anthropic runs large-scale code migrations with Claude Code" is an Anthropic article dated July 16, 2026. It is a step-by-step guide to running large code migrations with AI agents. One case it includes is Bun's million-line port from Zig to Rust, a move of code from one programming language to another.